When you prepare an IAM role for running the Anthropic Terraform provider on Claude Platform on AWS, the provider's documentation says to restrict the role to only the workspaces and actions your configuration requires. One action should be among those allowed because the provider depends on it to verify the `workspace_id` argument, which names the existing workspace to manage. That action is `aws-external-anthropic:ListModels`.